Picture a parent organization with several organizations beneath it, where one Claude Console organization gets the Enterprise Frontier Safeguards beta on Claude Platform on AWS. Activity recording starts in that organization, and you have no self-service way to stop it there. It does not pass upward to the parent or sideways to the siblings merely because they share a parent. The recording comes from the Compliance API.